During code review on a real-estate listings product, someone notices that a single constant supplies the customer identifier for every Claude request. It was added for the automatic listing categorizer, and the newer agent-facing writing assistant copied it.

The categorizer is classified as a non-promptable offering and the assistant as a promptable one, and the company offers Enterprise Frontier Safeguards (EFS) with both on Claude Platform. The constant holds the ID of a shared user profile, one profile that covers many end customers. That is allowed for the non-promptable categorizer. A promptable offering's traffic must not be sent under a shared user profile, even if one product has both kinds of offering.

The fix is to send the assistant's requests under each end customer's own user profile: one per end customer, or two if it serves Claude to its own customers.